**A product label that falls into "Other"**

Spending that used to appear under Claude Tag now lands in the "Other" slice of a nonprofit's budget pie chart. The developer's filtered request still returns data, so the problem is hard to spot: only the code that maps product values to labels has stopped matching.

The spelling differs between APIs. The legacy Claude Enterprise usage and cost reports give Claude Tag usage `product: "claude-tag"`, with a hyphen. The beta Usage and Cost Analytics API returns `product: "claude_tag"`, with an underscore.

Requests are forgiving. The `products[]` filter on `/analytics/usage` and `/analytics/cost` accepts either spelling, so both of these select Claude Tag usage:

```
products[]=claude-tag
products[]=claude_tag
```

Code that reads responses needs the update. In Python, any comparison on `row.group.product` should check for `"claude_tag"`. A table that mixes rows saved from both APIs will contain both spellings.